Aiko publishes a small catalog of Claude Code plugins for her design studio. She wants the catalog file to carry a schema pointer, a version and a short summary at its top, and she wants each plugin's manifest to carry a schema pointer too. Her worry is that the checking command she runs before each release will refuse the extra fields.

From Claude Code 2.1.120, it accepts them. The command is:

```bash
claude plugin validate
```

At the top level of `marketplace.json`, the catalog file, it accepts `$schema`, `version` and `description`. In `plugin.json`, the file for a single plugin, the release added acceptance of `$schema`. The two files therefore gained different things: three top-level keys for `marketplace.json` and one key for `plugin.json`. Aiko needs 2.1.120 or later on the machine where she validates.